Lock-key limits are Zoom's concurrent request limits, which enforce single-concurrency on certain resource operations. The rate limiting guide in the Zoom plugin for Claude names two cases. Only 1 concurrent DELETE is allowed on the same userId, and a POST to `/v2/users` blocks GET/PATCH/PUT/DELETE until it completes. A violation returns an error like this:

```json
{
  "code": 429,
  "message": "Too many concurrent requests. A request to disassociate this user has already been made."
}
```